Authentication comes before planning in Anthropic's Terraform provider, and on the Claude API the credential determines which workspace the run acts in. A workspace that doesn't exist yet can't be that workspace, so creating it and managing its Managed Agents resources won't fit in the same `terraform apply`. Split the work across two configurations. Apply the first to get the workspace and a Workload Identity Federation rule for it, then run the second with a credential belonging to that workspace.